**Worked example: studying one address with Cotality's MCP server**

Cotality's MCP server brings the company's property data into Claude through named tools. Cotality's listing gives three example uses: looking up ownership and property characteristics for specific addresses, pulling climate risk scores for a portfolio, and checking home price trends and forecasts for a given market. This example starts from the first use and matches each question to a tool by the tool's name.

Suppose an appraiser has a street address and wants a picture of the property there.

1. **Finding the property.** Two lookup tools carry the `clip-` prefix: `clip-find_property_by_address` and `clip-find_property_by_clip`. The appraiser holds an address, so the first name is the one that fits.
2. **Describing it.** Property characteristics are the subject of `pd-get_property_characteristics`, the only tool with the `pd-` prefix.
3. **Valuing it.** For property value the server has `pv-get_property_value`, which is likewise alone under its prefix, `pv-`.
4. **Asking about the roof.** Roof age has a tool of its own, `at-get_property_roof_age`.
5. **Going further.** The `at-` prefix covers three tools in all. Besides the roof age tool, they are `at-get_property_analytics` and `at-get_property_climate_risk`.

Across these five steps the appraiser's questions touch four prefixes: `clip-`, `pd-`, `pv-` and `at-`. The climate risk tool in the last step shares its subject with Cotality's second example use, the pulling of climate risk scores for a portfolio.